**What's the starting value of the mobile restriction? I heard enabling HIPAA flips it to blocked.**

That's true only for some organizations. The Mobile app restriction setting for Claude's Team and Enterprise plans normally defaults to No restriction. The exception is an organization that enables HIPAA for the first time starting December 2, 2026. It begins with Block all mobile apps, which means users' phones may hide the organization and later remove its saved copy.

An organization that enabled HIPAA before December 2, 2026 starts at No restriction, and applying the HIPAA configuration later leaves the setting as it is. The date of first enablement is what decides the starting value.